Promptfoo is the tool used by the evaluation scripts for the "Summarization with Claude" guide in the GitHub repository anthropics/claude-cookbooks. Those scripts are kept in the `evaluation/` folder of the `capabilities/summarization` directory. Instructions for the evaluation are written up separately in `evaluation/README.md`, a path relative to that same `capabilities/summarization` directory.